**Looking for the entry form that adds a model to consult**

The `subagents.predefined_agents` list in Claude Managed Agents (beta) names agents to delegate to, so a model for mid-turn guidance does not go there. To let the primary thread (the session-level stream of the agent that the session runs) consult a model while it keeps doing the work, add a separate setting to the `multiagent` block: `"advisor": {"type": "enabled", "model": "<model id>"}`. Amazon Bedrock does not offer this. The configured model is called the advisor, and its rates apply to consultations.